An operator's own authorization service, when queried by self-hosted Claude Managed Agents 0.18.0 or earlier, is asked only about whole resources. For a memory store, for example, the question covers the store and never its parts. If any of your rules deny just part of a resource, change them to deny the whole resource before you roll back to one of these releases.